# From Deal Inputs to Deliverable: The returns-analysis Sequence

The returns-analysis skill in Anthropic's anthropics/financial-services repository leads Claude through five steps to model a private equity deal's IRR (internal rate of return) and MOIC (multiple on invested capital). EV below means enterprise value.

**Step 1: Gather deal inputs.** Claude asks for four groups of figures, or extracts them from prior analysis.

- For entry, it needs entry EBITDA on a last-twelve-months (LTM) or next-twelve-months (NTM) basis, the EV / EBITDA entry multiple, enterprise value, net debt at close, equity check size, and transaction fees and expenses.
- Financing covers senior debt (x EBITDA, rate, amortization), any subordinated or mezzanine debt, total leverage at entry as a multiple of EBITDA, and the equity contribution.
- The operating assumptions are annual revenue growth, EBITDA margin trajectory, capex as a percentage of revenue, working capital changes and the debt paydown schedule.
- Exit is described by the hold period in years, the EV / EBITDA exit multiple, and exit EBITDA calculated from the growth assumptions.

**Step 2: Calculate base case returns.** Claude fills in entry EV, equity invested, exit EBITDA, exit EV, net debt at exit, exit equity value, MOIC, IRR and cash-on-cash. A returns waterfall then shows the contributions of EBITDA growth, multiple expansion or contraction, and debt paydown, along with fee/expense drag.

**Step 3: Build sensitivity tables.** These are two-way matrices.

**Step 4: Run scenario analysis.** Three cases are modeled.

**Step 5: Produce the output.** Claude delivers an Excel workbook and a one-page returns summary.